The `actor` field of an `anthropic_access` activity, the Access Transparency event on the Compliance API Activity Feed, always holds the same value and never discloses the individual Anthropic employee. Two other fields describe the access: `accessor_department` names the Anthropic team that performed it, and the `reason_code` enum gives the reason. An excerpt shows the fixed `actor` beside example values for the other two:

```json
{
  "actor": { "type": "anthropic_actor", "email_address": null },
  "accessor_department": "Safeguards",
  "reason_code": "safety_review"
}
```